A chat application moves to a Claude model with a better time to first token (TTFT), and yet the reply area stays empty for longer than before. The explanation can be that the new model thinks before producing its first output. The shorter TTFT is real, but the visible part of the response begins later. On the Claude API, the measure that captures this is time to first visible output, which is later for a model that thinks up front.